Forty galleries need narrated tour scripts, so a museum's audio-guide vendor submits them all as one Message Batch on the Claude API with `claude-sonnet-5-6`. A few scripts run long, and the developer worries that one unfinished script will freeze the job and hold up the other galleries.

Resumable Messages, a beta feature, handles this at the level of the single request. A request that enables it can pause before Claude finishes its turn, meaning Claude's full reply to that request. The batch itself doesn't pause. When the batch ends, the developer finds the requests that paused and continues those turns in a later batch, using the resumption token from each paused result. Every batch needs the `resumption-2026-10-08` beta header, and each request opts in with `"resumption": {"type": "enabled"}` in its `params`. A request can also stop early without a token, so the code checks for one first.